A six-digit code is required on every event entering a public library system's log store. The developer has a sticky note with a few such codes for Anthropic records and no idea how they are derived.

They come from a formula. In the OCSF 1.6.0 mapping for Compliance API Security posture activities (OCSF is the Open Cybersecurity Schema Framework, an open schema for security events), `type_uid` is `class_uid * 100 + activity_id`. Attestation activities, of type `org_security_control_attestation_updated`, use class `3004`, and their `action` determines `activity_id`:

| `action` | `activity_id` | `type_uid` |
| --- | --- | --- |
| `attested` | `1` (Create) | `300401` |
| `cleared` | `4` (Delete) | `300404` |
| `lapsed` | `11` (Deactivate) | `300411` |

In Python:

```python
event["type_uid"] = event["class_uid"] * 100 + event["activity_id"]
```

For `lapsed`, that is 300400 plus 11. Other `action` values have their own codes under the same formula.